**Re-fetching without a cursor in MCP**

A list request sent without a cursor starts a paginated Model Context Protocol (MCP) list from its beginning; the `cursor` parameter is what selects a later page. The 2026-07-28 specification recommends this restart for a specific case: clients that require a consistent snapshot of the full list SHOULD re-fetch from the beginning with no cursor. The recommendation exists because MCP gives no cross-page consistency guarantee, and data that changes between page fetches can produce duplicates or gaps.